**Code review: a plain text document block that never asks Claude for citations**

*Context:* a Python application calls Claude on Google Cloud's Vertex AI to answer questions about an article. The ticket asks for answers that readers can trace to the article.

*Submitted code:*

```python
{
    "type": "document",
    "source": {
        "type": "text",
        "media_type": "text/plain",
        "data": article_text,
    },
}
```

**Comment 1: the source is right.** Type `text` with media type `text/plain` is the correct shape for plain text. Claude's citations feature, which reports the exact source material behind each part of a response, supports plain text documents as well as PDFs.

**Comment 2: citations are not enabled.** The feature is switched on by adding two fields to the document block, `title` and `citations`, and this block has neither. As written, readers will take the answers as something Claude recalled from memory or training data. They cannot verify the content, and they will not know that it is based on the article. Setting `citations` to `{"enabled": True}` instructs Claude to keep track of where it finds information.

**Comment 3: choose the title with readers in mind.** The `title` value is the document's name, and it appears in the returned citations. A label such as `earth article` tells a reader what was cited.

*Requested version:*

```python
{
    "type": "document",
    "source": {
        "type": "text",
        "media_type": "text/plain",
        "data": article_text,
    },
    "title": "earth article",
    "citations": { "enabled": True }
}
```

The two new keys are siblings of `source`, and the rest of the block is unchanged.